**`/claude-api` prompts for Claude Sonnet 5.6**

*Cheat sheet for having Claude do the Sonnet 5.6 legwork?*

There are four prompts, each starting with `/claude-api`.

To move an existing project to Claude Sonnet 5.6:

```text
/claude-api migrate this project to claude-sonnet-5-6
```

To see what would break while leaving the code untouched:

```text
/claude-api list what breaks moving to claude-sonnet-5-6. Don’t edit code.
```

To revise prompts, limited to fixes you approve:

```text
/claude-api update this project’s prompts for claude-sonnet-5-6. Only fix behavior that I confirm.
```

To begin from nothing:

```text
/claude-api build a small app that uses claude-sonnet-5-6
```

The first three work on a project you already have, and the last one creates something new. Keep the trailing sentences in the second and third prompts, since they limit what Claude is asked to change.